**Two inputs to the cost that a session budget tracks**

Tokens and running time both have prices that a self-hosted Claude Managed Agents server uses when it computes a session's cost for a session budget. Running time is priced at zero dollars per hour until an operator changes it, so its default is `"0"`. That hourly rate, in US dollars, is `pricing.session_runtime_per_hour` (environment variable `CMA_PRICING__SESSION_RUNTIME_PER_HOUR`). The per-model token rates live in `pricing.models`. In the settings file, the operator quotes every price, as in `"15"`.